Reading the SDK's `.h` header files is enough to implement any Zoom Windows Meeting SDK feature, provided the developer first understands one universal formula shared by all features. That claim comes from zoom-meeting-sdk-windows, a skill of the partner-built Zoom plugin in the anthropics/knowledge-work-plugins repository. The formula is taught in the document the skill ranks above all others in importance, `concepts/sdk-architecture-pattern.md`.